Going through last month, a ceramics maker finds two oddities. Square reports a payout that she can't locate in her books, and her books hold a deposit that no payment service accounts for.

The month-end-prep skill in Anthropic's small-business plugin has a separate label for each case when it matches processor settlements against the accounting ledger's bank deposit lines. A settlement that exists with no ledger deposit is flagged as "missing in the ledger." A ledger deposit that exists with no settlement is flagged as "deposit not in processor data." Her Square payout would carry the first label, since the processor has it and the books don't. The unexplained deposit would carry the second, since the books have it and none of the settlement reports fetched for that month do.